**What belongs in the catch block around my tool call?**

*Beginner here, using `claude-opus-5-6` on the Claude API. My weather lookup sometimes throws, and right now I only print the exception.*

Turn the exception into a `tool_result` block, the reply to Claude's `tool_use` request. Put the error message in `content`, set `"is_error": true`, and copy the `id` of the `tool_use` block into `tool_use_id`:

```json
{
  "role": "user",
  "content": [
    {
      "type": "tool_result",
      "tool_use_id": "toolu_01A09q90qw90lq917835lq9",
      "content": "ConnectionError: the weather service API is not available (HTTP 500)",
      "is_error": true
    }
  ]
}
```

With that message, `claude-opus-5-6` can call the tool again or explain the failure to your user, for example by saying that the weather service is unavailable and suggesting a later attempt. Because a retry is possible, cap the number of retries in your loop.